An Organization Admin selects a workspace in the Claude Console, expecting to attach an AWS KMS key permanently, yet no **Encryption key** setting is visible. Choosing **Standard data retention** brings it up. After the admin clicks **Save**, data retention terms are presented and need a click on **Accept**. These two additions to customer-managed encryption key (CMEK) setup apply to Claude Platform organizations that have legacy zero data retention (Legacy ZDR).